# Design note: application and data are removed separately in the Claude Science desktop app

**Status.** The Claude Science desktop app has closed, and Claude Science is now in Claude. Standalone access ended on December 16, 2026 (January 8, 2027 for Enterprise).

**Two removals.** Uninstalling takes away the application only. The data folder, `~/.claude-science` on macOS and Linux or `%USERPROFILE%\.claude-science` on Windows, survives with its projects, artifacts, and conversation history. Those go when you delete the folder or, on Windows, run `claude-science uninstall --purge`.

**What each removal costs.** The app isn't offered for download anymore, even for reinstalling. Deleting the folder signs you out and removes every project, artifact, conversation, environment, and setting, together with the work you could have added to Claude. Your Claude account is not a backup from which the app can restore that folder.

**Order of operations.** Add your work at claude.ai/move-claude-science first, then copy out anything else you want:

- An artifact is saved with **Download**.
- A project's files are saved by copying its folder from inside the data folder.
- A conversation lives outside the project's folder, and one can be saved as a JSON file.

Keeping every conversation in the app requires leaving both the data folder and the folder under **Settings > Storage > Data location** in place.

**A second location.** When **Data location** points somewhere other than the default, data is split. Current projects are in that folder, while environments, the sign-in, and perhaps older projects remain in the default. To erase everything, move your own files out of the **Data location** folder, delete it, and delete the default folder. Files in folders you granted to Claude are untouched unless they lie inside the **Data location** folder.